A formatted case summary for the student to analyze and the professor to review is the product of intake in the Legal Clinic plugin from the Claude marketplace. The structured process behind that summary draws on templates for each practice area, spots issues across areas, flags conflicts and assigns a triage classification. The skill that carries this out is named `client-intake`.